To cover every country version of one site with a single line, Henrik wrote a Claude Code permission rule with a star at the end of the name, in the style of `example.*`. His localization scripts still could not count on reaching those hosts from the Bash sandbox, the Claude Code feature that limits which network hosts Claude's shell commands can reach.

The position of the wildcard is the problem. Claude Code can apply `WebFetch(domain:host)` allow and deny rules to sandboxed commands, but the sandbox can ignore a wildcard later in the name, such as `example.*`. Two forms are the right ones: an exact host such as `example.com`, or a subdomain wildcard such as `*.example.com`. Henrik replaces his rule with one per domain, for example:

```text
WebFetch(domain:example.com)
WebFetch(domain:*.example.com)
```